A script meant to give Claude tools in a team's Slack channel finds no `slch_` ID to send. In the beta Claude Tag API, open only to Claude Enterprise organizations, channels and workspaces have IDs only when they are set up. Attaching a Bundle (a named set of access for Claude) will not perform the setup for the channel. The channel has to be set up first, and the Bundle attached afterward.